**Halfway through comparing speed changes on our Claude API eval, I realized one of my decision rules was badly worded. Am I stuck with it, or do I have to start over?**

Neither. The decision rules of a measured latency search (five written rules covering the wait and percentile, the quality bar, the cost limit, differences in seconds, and ties) go into the report file before the first comparison, but they can be changed later. The condition is that the reason for the change is recorded right beside the rule in that file. Rules are written first so that none is picked after seeing its result, so a quiet edit is not acceptable: the revised rule carries its explanation with it.